The `/debug` skill in the Engineering plugin of Anthropic's knowledge-work-plugins repository asks the user to describe the problem, and it names five kinds of input that help: an error message or stack trace, steps to reproduce, what changed recently, logs or screenshots, and expected versus actual behavior. The skill introduces the list with "Any of these help", so it does not demand all five.